**How Claude Code 2.1.234 addressed credential leaks and email use**

To harden the remaining pre-approval file accesses against the NTLM credential-leak vector, Anthropic changed how Claude Code handles file uploads, workflow scripts, CLAUDE.md includes, session restore and remote file reads. From version 2.1.234 these refuse `\??\` paths, known as Windows NT-namespace paths. A separate item in 2.1.234 concerned the user's account email: Claude is instructed that the address serves only to identify the user and should not go to unrelated services unless the user requests it.